**Q: Reviewing the Meeting Prep Agent cookbook in anthropics/financial-services. My reading is that `news-reader` is the piece exposed to untrusted input and can neither write files nor use connectors. Correct?**

Correct. The Meeting Prep Agent managed-agent template treats client-provided documents and inbound emails as untrusted, and `news-reader` is the one tier of its three-tier split that touches untrusted documents. It has the `Read` and `Grep` tools only, so `Write` and `Edit` are not among them, and its connector list is empty. Those capabilities sit in tiers that do not touch untrusted documents: `profiler` has the CRM and CapIQ (read-only) connectors, and `pack-writer` has `Read`, `Write` and `Edit` and produces the briefing pack.